**Our spawn script forwards `ANTHROPIC_ENVIRONMENT_KEY` into every container. It's scoped to one environment, so that's tight enough, isn't it? This is a self-hosted Claude Managed Agents server.**

No, remove it. An environment has many sessions, and the server honors the environment key for all of them. A production worker container serves exactly one session, so forwarding the key gives it far more access than its job requires.

The credential to hand over is the work item's secret. The server accepts that secret for the one session it belongs to and for no other. Change the spawn script so that each container receives its own work item's secret and `ANTHROPIC_ENVIRONMENT_KEY` never enters a session's container.